A hiking-trail guide app writes route summaries with Claude from Python. Its developer is about to retire a legacy workspace key, and the new service account key must serve several workspaces. His checklist has one line: change the secret.

The list is a step short. A key scoped to the organization requires every Claude API request to name a workspace in the `anthropic-workspace-id` header. Without it, the API returns a 400 `invalid_request_error`. The Python SDK can set the header once per client:

```python
client = Anthropic(
    default_headers={"anthropic-workspace-id": "wrkspc_01AbCdEfGhJkLmNpQrStUvWx"},
)  # reads ANTHROPIC_API_KEY

message = client.messages.create(
    model="claude-opus-5-6",
    max_tokens=1024,
    messages=[{"role": "user", "content": "Summarize this trail."}],
)
```

To set it on one request, pass `extra_headers` to `client.messages.create`. Workspace IDs appear in the **ID** column of the Claude Console's Workspaces page (`platform.claude.com/settings/workspaces`). Admin API requests refuse the header, so it belongs only on Claude API calls.